# Worked example: a price-sheet agent in Claude Managed Agents

A developer has a file of SKUs and wants a Claude Managed Agents agent to look up each price on two known supplier sites, then deliver a CSV and an Excel workbook.

**Input file.** The SKU list is uploaded through the Files API and mounted as a resource (YAML notation, placeholder values):

```yaml
{type: "file", file_id: "<uploaded file id>", mount_path: "<path>"}
```

Seeded files are read-only. Had the input lived in a repo, a `github_repository` resource would mount it on disk from a URL, with optional `mount_path` and `checkout` and a token supplied at session setup.

**Web tools.** The agent must find product pages, which is the job of `web_search`, and read them, which is the job of `web_fetch`. Both are enabled on the prebuilt toolset:

```yaml
type: agent_toolset_20260401
configs: [{name: web_fetch, enabled: true}, {name: web_search, enabled: true}]
```

Because the supplier sites are known, they go in each tool's `allowed_domains`. The environment (the sandbox config) uses `limited` networking, so they also go in its `allowed_hosts`, which opens them to the sandbox too.

**Skills.** The workbook calls for the prebuilt `xlsx` skill. The prebuilt `docx`, `pptx` and `pdf` skills serve jobs that produce those formats. A custom skill would be referenced by `skill_id`, and the ceiling is 500 skills per session, counting prebuilt and custom together.

**Kickoff.** The price sheet is one checkable deliverable, so the session starts with an outcome: a rubric that the harness grades against while it iterates. One criterion reads "a CSV with a numeric `price` column per SKU", which can be graded independently of the others.